**Escalation map: when an EFS platform contacts its Anthropic account team**

Several parts of offering Enterprise Frontier Safeguards (EFS, beta) to end customers on Claude Models on Google Cloud (Google managed) go through your Anthropic account team. The table uses one term: the data controls API (beta) sets an end customer's own encryption key and bucket on that customer's user profile.

| Trigger | When to ask | Reason |
| --- | --- | --- |
| You use domain-restricted sharing or VPC Service Controls | Before setup | Either one can block setup. Your Google Cloud account team can also help. |
| An end customer needs their own bucket | Before you begin | The team provides the full steps. |
| That customer's Messages API requests need projects to go through | Before sending traffic | The team sets up the sending projects. |
| Data controls API calls return a 404 error | When it happens | This error goes to the team. |

For the sending projects, don't offer the project where you saved your own bucket. Each one must have no EFS bucket set, and no other organization may use it for EFS. Otherwise requests might fail, or the customer's data might never get to their bucket.

Two checks are yours to make. Calls that update the key and bucket settings need an access token from a user or service account holding the admin role in your Anthropic organization. A 400 error when setting a key or bucket is expected until the end customer has proved they own the Google Cloud project that holds it and Anthropic has approved that customer.